**The seven-day tracking limit on cloud MCP tasks**

The seven-day tracking limit applies to MCP tasks, the long-running tool calls a Model Context Protocol server runs as jobs, in Claude Code cloud sessions and claude.ai chats. It limits tracking only, so the job itself can still be running when the limit arrives. What to do when Claude reports it depends on where you are. In a cloud session, ask Claude to check the task again. In a chat, ask Claude to find the outcome with the server's other tools.